Invoices pile up on the desk of an accounts payable clerk who opens each one, notes the same details and decides whether anything looks off. He would like to explain his method once and stop handling files singly.

The Kolena connector for Claude is built around that idea. According to its listing in the Claude marketplace, the user describes three things in natural language: the fields, the checks and the judgment calls. Kolena then codifies that description into an Agent, which applies the same rules to every lease, invoice or filing that arrives afterwards. The clerk would tell Claude which fields he pulls from an invoice, what he verifies, and where he uses discretion. The listing presents this as going beyond reading one file at a time.